**Estimating the bill for a turn that pauses three times**

Adding up output alone understates what a multi-request turn costs. Text that Claude generated in the first request is counted again, this time as input, in each later request that continues the same turn. With three pauses there are three continuing requests, and all of them count the turn's prior output on the input side. This is the cost consideration attached to Resumable Messages, the Claude API beta (header `resumption-2026-10-08`) that lets a single assistant turn finish across several requests by way of a resumption token.